Ben leads a web team whose members use several AI coding tools. The repository already has one instruction file written for such agents, and a new hire who uses Claude Code asks whether everything has to be duplicated in a second file.

If that file is `AGENTS.md`, a duplicate may be unnecessary. `AGENTS.md` holds project instructions written for AI coding agents, and Claude Code can load it in place of a `CLAUDE.md`, the file that normally carries a repository's conventions, common commands, and architectural context for Claude.

The file's location is flexible. `AGENTS.md` can sit in the project root, inside the `.claude/` directory, or in any directory. Ben can keep writing the team's instructions there for Claude Code and the other agents.